**Q: What does a template file for `/legal-response` look like?**

The legal-response skill in Anthropic's Legal Productivity Plugin uses a markdown format. It opens with the template name, category, version, last reviewed date and approver. Seven sections follow: Use When, Do NOT Use When (Escalation Triggers), Variables, Subject Line, Body, Follow-Up Actions and Notes. Variables is a table of variable, description and example, and Notes holds special instructions for the template's users.

```markdown
## Template: {{template_name}}
**Category**: {{category}}
**Version**: {{version}} | **Last Reviewed**: {{date}}
**Approved By**: {{approver}}

### Use When
- [Condition 1]
- [Condition 2]

### Do NOT Use When (Escalation Triggers)
- [Trigger 1]
- [Trigger 2]

### Variables
| Variable | Description | Example |
|---|---|---|
| {{var1}} | [what it is] | [example value] |
| {{var2}} | [what it is] | [example value] |

### Subject Line
[Subject template with {{variables}}]

### Body
[Response body with {{variables}}]

### Follow-Up Actions
1. [Action 1]
2. [Action 2]

### Notes
[Any special instructions for users of this template]
```